A request for a project's attachments in the Claude Compliance API returns at most 20 results when the client does not specify a number. A client that wants smaller or larger responses can choose any maximum from 1 to 100, and 100 is the ceiling. The control for this on `GET /v1/compliance/apps/projects/{project_id}/attachments`, the List project attachments endpoint, is the optional query parameter `limit`.